**Four practices for non-technical builders using Claude Code**

Anthropic's January 2026 article about growth marketer Austin Lau draws four best practices from his experience, addressed to marketers and to anyone else without a technical background who wants to build custom tools with Claude Code. They are to start with small, repetitive steps, to let curiosity drive the work, to talk to Claude as if explaining a problem to a colleague, and to build on resources that already exist.

Austin's own history illustrates starting small. His advice is to think through which areas of your work are repetitive or could be automated and to begin with "a very, very small and easy thing." His first project fit that description: a very simple calculator app, requested just to see how Claude would respond. Claude produced the back end and a simplistic front end and explained how to run it, and the result changed what Austin believed he could achieve at work.

His Figma plugin shows the conversational practice. He opened Claude Code, described in plain language the repetitive copying and pasting he faced in Figma, and asked for help building a plugin. Claude researched how best to build one and what the limitations were, then began prototyping. Some troubleshooting followed before the plugin was installed and working.

"You don't need to know how to code," Austin said. What is needed, in his view, is the ability to explain the challenge and what you are trying to solve in a very clear, concise manner. The article supports this with an argument about expertise: non-technical employees are already subject matter experts who understand their workflows, feel the friction points and know what output they need, and Claude Code lets them fix recurring technical problems themselves.